The HTTP handler at a moving company is written in Go and already accepts the notice that its truck-loading agent has begun a run. Its author wants one call that grabs the job and finishes it, so that the handler stays short.

For Claude Managed Agents self-hosted work, the Go SDK offers no `RunOne` shortcut. After a `session.status_run_started` webhook, the service acknowledges the delivery and starts a goroutine off `context.Background()`, since the session run outlives the delivery timeout. The goroutine loops over `poller.Next()` and services each item:

```go
for poller.Next() {
	item := poller.Current()
	worker.HandleItem(ctx, environments.HandleItemOptions{
		WorkID:         item.ID,
		EnvironmentID:  item.EnvironmentID,
		SessionID:      item.Data.ID,
		EnvironmentKey: environmentKey,
		WorkSecret:     item.Secret,
	})
}
```

Here `poller` comes from `environments.NewWorkPoller`, and `worker` is the SDK's environment worker. Leaving out `WorkSecret` makes sessions with memory stores fail at claim time. The process has to keep running until the goroutine finishes.